**`mcp_oauth` and `static_bearer`: keyed by server URL**

`mcp_oauth` and `static_bearer` are the MCP (Model Context Protocol) credential types in a Claude Managed Agents vault. Each credential is keyed by `mcp_server_url`, and its token is injected automatically when the agent connects to a server at that URL. For the declaration below, the credential's `mcp_server_url` would be `https://mcp.linear.app/mcp`:

```json
{
  "mcp_servers": [
    { "type": "url", "name": "linear", "url": "https://mcp.linear.app/mcp" }
  ]
}
```

No other way of authenticating MCP servers exists in Managed Agents.